Ravi supports two agents, one written in TypeScript and one in Python, that read allowed abilities from a shared form. Someone left a row blank, both agents stopped at startup, and his log alert matched only one of the failures.

Both failures come from the Claude Agent SDK, which rejects an empty name in the `skills` list, the `query()` option naming the Agent Skills (`SKILL.md` packages) Claude may invoke. The wording differs by one character. The TypeScript SDK throws an `Error` reporting `Skill names must be non-empty strings.` with a final period. The Python SDK raises `ValueError` reporting `Skill names must be non-empty strings` without one.

An alert on the text without the period catches both. The check exists from TypeScript Agent SDK 0.3.221 and Python Agent SDK 0.2.129. To allow no skills on purpose, pass `[]`, not `[""]`.